A patient advocate at a rare-disease charity spends her afternoons helping families understand what research is under way for their condition. She already uses Claude to draft letters and summaries, and she wants it to be able to reach registered study records instead of having to copy each one into the conversation herself.

The Clinical Trials Connector addresses this. It gives Claude access to data from ClinicalTrials.gov, the registry where clinical studies are recorded. In the Claude marketplace on claude.com, the listing appears under the short name "Clinical Trials", with the one-line description "Access ClinicalTrials.gov data". To set it up, she opens https://claude.com/marketplace/plugins/clinical-trials-connector and selects the "Add to Claude" link, which opens in a new tab. The name to look for is "Clinical Trials", even though the listing's text calls it the Clinical Trials Connector.